A user on a paid Claude plan who wants one task to run from a spreadsheet into a slide deck begins by downloading the Claude in Excel and Claude in PowerPoint add-ins. Mac and Windows are both covered, and every paid plan was included when Anthropic announced the release. The feature, which Anthropic describes as Claude working across Excel and PowerPoint, was made available with the status of a research preview.